A one-line log entry per completion might record why generation ended, which choice it was, which model answered, the creation value, the object type and an identifier. Every one of these is available when an official OpenAI SDK calls the Claude API through Anthropic's compatibility layer. The per-choice values come from `choices[].finish_reason` and `choices[].index`. The response-level values come from `model`, `created`, `object` and `id`. All six fields are fully supported.